A data analyst at a plant wants to know how daily figures get saved behind the live operations page and how the trends are pulled back out. In the Claude for Manufacturing plugin, each live dashboard keeps its history in the artifact's own database, and skills reach it with the `ArtifactData` tool. To write one record, a skill uses the action `set`, which overwrites by key, against the dashboard URL. To write several, it uses `batch`. To read history for trends, it uses the action `query` or `list` on the collection: `pulse_days` for the Operations Command Center, `ncrs` for the Quality Register. Because a write is a `set` by key, such as `Fairview_2026-08-31`, a re-run overwrites that day's record and never adds a second one.